Arjun shares a plugin with teammates that gives the Claude Desktop app's Code tab a warm palette. He wants to add chat bubbles, but some teammates run older builds and shouldn't lose the palette.

His plugin is a Claude Code mod. A message style combines with colors or a backdrop only when one mod passes them all in one `$.theme.set` call. Claude Code versions before v2.1.329 reject a call that includes `style` or `sound`, so the mod should catch the error, log it, and repeat the call without those two:

```javascript
try {
  await $.theme.set({ colors: theme, style })
} catch (error) {
  $.ui.log(error.message)
  await $.theme.set({ colors: theme })
}
```

Here `theme` is what `makeColors` returns and `style` holds the bubble settings. Any backdrop belongs in both calls. Colors themselves require v2.1.324 or later.